**Letting the API retry a blocked Claude Fable 5 turn**

To have a turn blocked by Claude Fable 5's classifiers rerun on Opus 4.8 within a single call, name the second model in the Messages API request and opt in to the `server-side-fallback-2026-06-01` beta. With the Anthropic Python SDK:

```python
from anthropic import Anthropic

client = Anthropic()
response = client.beta.messages.create(
    model="claude-fable-5",
    max_tokens=1024,
    messages=[{"role": "user", "content": "Hello, world"}],
    betas=["server-side-fallback-2026-06-01"],
    fallbacks=[{"model": "claude-opus-4-8"}],
)
```

The retried response comes back annotated, so the switch is detectable. Available on the Claude API and Claude Platform on AWS, this feature is called server-side fallback.